An admin tool that edits Bundles through the Claude Tag API (in beta, open only to Claude Enterprise organizations) needs to expect a family of refusals with HTTP status `400`. They arise from changes to a Bundle's domain entries, credentials, plugins, repositories or instructions. Since the status is the same for each, the tool tells them apart by reading `error.details.error_code`, where these Bundle errors show up as `cmek_not_ruled_out`, `cmek_operation_unsupported`, `bundle_attachment_not_supported` or `bundle_on_call`. CMEK stands for customer-managed encryption keys.